**The `ask` outcome: what triggers it and what is emitted**

`ask` is the permission outcome in Claude Managed Agents (beta) under which a tool call waits for your approval. It has two causes. The tool may be under the `always_ask` policy, where every call waits. Or the tool may be under `auto`, the policy in which the server evaluates each call, and the server reached no determination. In either case the session emits an event for the call: `agent.tool_use`, `agent.mcp_tool_use` or `agent.custom_tool_use`.